Idle cleanup stays disabled for as long as a rolled-back self-hosted Claude Managed Agents deployment runs 0.17.x or an earlier release. The feature removes a session's `/workspace` files after a set idle period, and on those releases it can delete files that you still need. Waiting a number of days doesn't lift this condition. It ends only when you upgrade again, and idle sessions keep their files until then, so check disk space regularly.